**Using Remote Control at claude.ai/code. Can I diff my session's work against a different branch? Also, the new-session picker looks different.**

Both come from Claude Code 2.1.341 (December 9, 2026). For Remote Control, it added a "Compare against" option to a session's Changes pane at claude.ai/code. The option compares the session's pushed commits with another GitHub branch, so push your commits first if you want them included.

As for the picker, the same release changed how you choose where a new session starts: you select a computer first, and then one of that computer's folders.